A data engineer at a weather-analytics firm, Mei, runs an automation that switches a paused Claude API key back on. It stops with an HTTP 403, and her error handler files every 403 under one generic label, which leaves her little to investigate.

The Enable API Key endpoint, `POST /v1/organizations/api_keys/{api_key_id}/enable` in the Claude API's beta organization API, has two specific error codes that come with HTTP status 403. One is `api_key_requester_unconfirmed` and the other is `sandbox_egress_restricted`.

Either code arrives as the value of `error.details.error_code` in the response body. Mei can change her handler to read that field and record the exact string, so that the two cases appear separately in her logs. She should keep a default path too, because the endpoint can also return the general Claude API HTTP errors.